**Running `tests/test_example_postgres_session_store.py` locally**

`tests/test_example_postgres_session_store.py` holds the tests for `PostgresSessionStore`, the Postgres reference session store adapter in the Claude Agent SDK for Python. The tests need a real server. Start one from the `postgres:16-alpine` Docker image on port 5432, then run `pytest` with `SESSION_STORE_POSTGRES_URL` pointing at it; without that variable the tests skip.

```bash
docker run -d -p 5432:5432 -e POSTGRES_PASSWORD=postgres postgres:16-alpine

SESSION_STORE_POSTGRES_URL=postgresql://postgres:postgres@localhost:5432/postgres \
    pytest tests/test_example_postgres_session_store.py -v
```